**Confirming that console settings reached a developer's terminal**

After turning on sign-in from Claude Code in the Enterprise Admin Console, an administrator needs to know that the organization's settings are in effect on developers' computers. One developer who has signed in to the organization can run the check by launching `claude` and entering `/status`. The row to read is **Setting sources**. Claude Code uses its own label there for the console's settings, so the text to look for is `Enterprise managed settings (remote)`.